**Rows 15 and 17: the remaining Look into cases**

Row 15 of the Compliance API's daily Security posture check fits an `attested`, `changed`, or `renewed` activity when the endpoint's `attestation` is `null` and no earlier decision-table row applies. The attestation was most likely cleared, so store a placeholder, a stand-in for the missing record, and flag it for review once. Row 17 catches any other combination of stored activity and response entry, which is also flagged for review once.